**Q: I assumed Adspirer Social Ads just takes whatever conversion numbers the platforms report and has no way to check the tracking. Am I wrong?**

Yes, that assumption is mistaken. Adspirer Social Ads, a paid social agent for Meta and TikTok advertising in the Claude marketplace, runs conversion-tracking audits, which are checks on how conversions are being recorded. The audits cover three things: the Meta Pixel, the Conversions API and the TikTok Pixel. Their purpose, as the listing puts it, is "so you know the numbers are real before you act on them." These audits sit alongside the agent's cross-platform reporting and its conversion-funnel analysis.